`web_search` and `web_fetch` are the two web tools in the Claude Managed Agents prebuilt toolset, `agent_toolset_20260401`. The first finds pages, and the second reads a URL. Each has its own entry in the toolset's `configs`, where `enabled: true` switches it on. This example enables both:

```yaml
type: agent_toolset_20260401
configs: [{name: web_search, enabled: true}, {name: web_fetch, enabled: true}]
```